A founder whose app tracks sleep and symptoms assumes that, since she doesn't run a clinic, a launch review will have little to say about medical rules. Her attorney runs the review to see what it raises.

The launch-review skill in the product-legal plugin of Anthropic's claude-for-legal repository has a health overlay, a list of sector regimes that Claude is told to surface before calibrating severity. It covers:

- HIPAA, if the company is a CE or BA (covered entity or business associate)
- FDA SaMD, clinical decision support and the general wellness exemption
- state health-privacy laws: WA MHMDA, NV SB 370 and the CT HIPAA-analog
- the FTC Health Breach Notification Rule for non-HIPAA entities

HIPAA is conditional in this list, while the FTC rule is listed for entities outside HIPAA. The plugin's output is a draft, so her attorney verifies and decides which regimes apply.